**Seeing an entire Managed Agents session across traces**

*One session is one trace ID, right? I filtered on it and half of my Claude Managed Agents session is gone.*

A session doesn't always fit in one OpenTelemetry trace. Its spans can be spread over several, for example when you send a later request from a new root trace. With multiagent orchestration on, the session can also have several threads.

To collect the whole session with all its threads, group spans by the `anthropic.session.id` attribute and run that query across traces. If you want a single thread instead, the attribute to group by is `gen_ai.conversation.id`, which holds the session thread ID.